Claude Models on Google Cloud (Google managed) offers two ways to keep zero data retention (ZDR) away from requests that shouldn't get it. You can use a new project, set up to meet its models' 30-day retention requirement, and leave it unlinked in the Verification Portal until your Anthropic account team confirms that ZDR is kept off it. Or, before accepting the Platform Zero Data Retention terms, you can ask the team to keep ZDR off an already linked project. That whole project must then meet the same requirement, and you accept only after they confirm.